**Q: I remapped Enter to insert a newline in the Claude Code prompt. Will that break opening rows in the agent panel below the prompt?**

No. While a footer item is selected, such as a row in that agent panel, `Enter` opens it. This holds even when you rebind `Enter` in the `Chat` context (the main chat input area) to `chat:newline` or `chat:queueSubmit`. The `Footer` context binds Enter to `footer:openSelected` by default.

Your other chat shortcuts aren't switched off either. `Chat` bindings on keys that the `Footer` context doesn't bind keep working while an item is selected. `Shift+Tab` is an example: `Footer` has no binding for it, so it still runs `chat:cycleMode` with a row selected.